**Q: What kinds of apps can Claude spin up on Render through the connector?**

Three kinds: web services, static sites and cron jobs. The Render connector in the Claude marketplace is Render's official MCP server, and it can both create and deploy all three. Each type has its own creation tool: `create_web_service`, `create_static_site` and `create_cron_job`. For existing resources, the tool list includes `update_static_site` and `update_cron_job`, along with `list_services` and `get_service`. You make these requests in natural language, within a Render workspace you have chosen.